The single-laptop trial of Claude Desktop with Claude for Government went well, and Sofia Marchetti, who manages devices for a housing agency, started retyping the settings by hand to build something her device management system could push.

Claude Desktop's configuration window, opened with **Developer** > **Configure Third-Party Inference**, has an **Export** menu that generates those files. Sofia makes one check before exporting and another before deploying.

First, **Trust bootstrap-delivered settings** in the **Source** section should be off, so that the exported files do not include it. Second, the resulting profile must set the fleet deployment keys: `bootstrapUrl` with the agency's bootstrap address, `disableDeploymentModeChooser` as `true`, and `deploymentMode` as `3p`, which is required on Claude Desktop 4.16336.0 or later. Earlier versions read `disableDeploymentModeChooser`, so she sets both.